For tidiness, the developer of a museum's collections assistant plans two settings entries for one hosted archive service: one covering lookups, another covering edits.

The MCP connector (beta, Messages API) doesn't allow that layout. The API enforces a one-to-one pairing between Model Context Protocol (MCP) server definitions and toolsets. Every server in the `mcp_servers` array must be referenced by exactly one `mcp_toolset` in `tools`, so two toolsets break the rule, and so does none. The reverse is checked as well: each toolset's `mcp_server_name` must match a server defined in `mcp_servers`. The lookup and edit settings therefore share one toolset, separated by tool name in `configs`. These are the Python arguments for `client.beta.messages.create`:

```python
mcp_servers=[
    {
        "type": "url",
        "url": "https://example-server.modelcontextprotocol.io/sse",
        "name": "archive-mcp",
    }
],
tools=[
    {
        "type": "mcp_toolset",
        "mcp_server_name": "archive-mcp",
        "configs": {
            "search_objects": {"enabled": True},
            "edit_object": {"enabled": False},
        },
    }
],
```